**`has already been redeemed` and message threads**

```text
fallback_credit_token: has already been redeemed; retry without it
```

Behind this 400 `invalid_request_error` is a simple limit: a fallback credit token from a message thread works one time. Fallback credit is the Claude Platform beta (header `fallback-credit-2026-07-01`) in which a refusal can include a token to present when retrying on another model. After that token has been used, presenting it again only repeats the error, so the following attempt leaves the token out.